"Get TTFT under two seconds," reads the ticket assigned to a developer on a hiking-route app that uses the Claude API. Before tuning anything, she has to learn which moment the ticket means, because the abbreviation is used in two ways. Anthropic's latency optimization guide reserves TTFT, time to first token, for the first token of any kind, thinking included. Many people use the same letters for the first output after thinking, which the guide calls time to first visible output: the first text or the start of a tool call.

When the model thinks first, the two can be many seconds apart, so one reading may meet the target while the other misses it. The application's code or logs settle the question. She finds the line that stops the timer and checks whether a thinking token triggers it or only usable output does.